# Troubleshooting: a skill breaks after it passes scanning in Claude Desktop on 3P

**Symptom.** Your organization runs Claude Desktop on third-party (3P) with skill scanning on, so a model checks the skills that users save for signs of malicious content. A user uploads a skill that includes a Windows batch file. The skill gets the result **Pass**, but the batch file no longer works, and the app showed no message about a change.

**Cause.** After a **Pass** or **Caution** result, Claude Desktop saves altered versions of the text files in a skill or plugin. Among other edits, Windows line endings become Unix line endings, curly quotes and no-break spaces are replaced, and most invisible and control characters are removed. Neither the user nor the administrator is told, and the app keeps no copy of the originals.

Windows batch files are one known casualty. Signed or hashed files can break too, and so can a reference to a file name that contains a curly quote.

**What doesn't help.** An administrator can't exempt a single skill or plugin from these edits. Turning scanning off doesn't bring the original files back either.

**What helps.**

1. While scanning is off, the user can upload their own copy of the skill or plugin again. Claude Desktop then saves it unchanged.
2. To give users the skill with its characters intact, put it in a plugin and deliver that plugin from your marketplace or your organization plugins directory. Claude Desktop neither scans nor edits those plugins, so review the skill's files yourself before you distribute them.